`kubectl get --raw /openid/v1/jwks`, run from inside a Kubernetes cluster, returns the cluster's key set (JWKS). Claude API Workload Identity Federation (WIF) needs these keys pasted in when the issuer URL is not reachable from the public internet. Choose the `inline` JWKS source and supply only what the `keys` array contains, leaving off the `{"keys": [...]}` wrapper:

```json
{
  "name": "onprem-k8s",
  "issuer_url": "https://kubernetes.default.svc.cluster.local",
  "jwks": {
    "type": "inline",
    "keys": [{ "kty": "RSA", "kid": "...", "n": "...", "e": "AQAB" }]
  }
}
```